The platform lead at a large online-course provider runs heavy production automation for class meetings, and instructors now also want an AI assistant. She wonders whether the whole system should move to one approach. The "APIs vs MCP Routing" guide, found in the partner-built Zoom plugin in Anthropic's knowledge-work-plugins repository, has a row in its decision matrix for exactly this mix: high-volume production automation plus AI assistant workflows.

The route is two skills together, `zoom-rest-api` and `zoom-mcp`. The instruction reads, "Keep core actions in APIs; expose curated tool surfaces via MCP." The split follows what each side does best according to the guide: the REST API gives direct control over requests, retries and idempotency, while MCP lets an agent choose tools according to context. She would leave the production actions on the APIs and offer the assistant a selected set of tools through MCP.